# On-demand actions and Zaps compared: cost and failure

The Zapier reference (`use-zapier.md`) in the build-connector skill of Anthropic's Small Business plugin describes two build modes. On-demand actions, the default, are exposed by the Zapier MCP server and called by Claude only when a skill runs. A Zap, the exception, is a standing automation on Zapier's side that runs without Claude. Zapier bills per task, and the reference requires that the business owner see a cost estimate before any build.

| | On-demand actions | A Zap |
|---|---|---|
| What counts as a task | Roughly every `execute_zapier_*_action` call that runs | Every action step that runs on every record that gets through |
| What to count | Calls per month | Steps per event |
| Check when output is empty | `inspect_zapier_actions` | The Zap's run history |

A Zap has a cost control of its own. The reference says to put a Filter by Zapier step immediately after the trigger and ahead of any action that costs a task, set to the narrowest condition the scope defines. Most scopes want only a subset, for instance open work orders and not all work orders. Because filtered-out runs are cheaper than full runs, the reference names that filter as the single biggest lever on the monthly bill.

Failures look the same whatever their cause. A disconnected app account, a deprecated trigger or action version and a reached task limit all produce no error and no output. The reference therefore treats empty output from a Zapier action as broken until proven empty, and it tells Claude to run the check in the table before reporting "no records."